Approval by the user comes before the final work product in one of Harvey's legal AI products. Each checkpoint lets the user step in to add content, edit it, delete it or reshape it, and the Harvey system generates the finished output from there. Harvey's Head of Applied AI, Niko Grupen, gave this account of the human-in-the-loop design used in Harvey Workflows.